# Code Review: Revoking a Tool Without Losing the Prompt Cache

**Context.** A Python service calls the Claude API with Claude Sonnet 5.6 and prompt caching. After a mode switch, it must withdraw the `get_weather` tool.

**Submitted change:**

```python
tools = [t for t in tools if t["name"] != "get_weather"]
```

**Comment 1: this discards the cache.** The `tools` parameter sits at the very front of the prompt prefix. Editing it invalidates the entire prompt cache, so it normally stays fixed for as long as the conversation lasts.

**Comment 2: use mid-conversation tool changes.** This beta feature, enabled with the header `inline-tools-2026-09-15` or `mid-conversation-tool-changes-2026-07-01`, adds and removes tools between turns while the cached prefix survives. Claude Sonnet 5.6 is supported. Leave `tools` as it was, and express the change as a `tool_removal` content block in a system-role message appended to `messages[]`. Its counterpart for adding a tool, `tool_addition`, travels the same way.

**Suggested replacement:**

```python
messages.append({"role": "system", "content": [
    {"type": "tool_removal", "tool": {"type": "tool_reference", "name": "get_weather"}},
]})
```

**Comment 3: watch the position.** A removal message has two legal places: immediately before an assistant message, or last in `messages`. If the service also appends the user's next message for this request, do that first and the removal second:

```python
messages.append({"role": "user", "content": user_text})
messages.append({"role": "system", "content": [
    {"type": "tool_removal", "tool": {"type": "tool_reference", "name": "get_weather"}},
]})
```

In the reverse order, the removal would be followed by a user message and would meet neither condition.